# Worked example: one revision round for a Claude skill

A bench scientist is taking AI Fluency for Scientists (beta), the Claude Academy course for bench, computational and clinical life scientists. It assumes no AI background, and its 2-to-7-minute lessons are mostly hands-on exercises in Claude. She has a skill that she calls "protocol summary". A skill is a set of written instructions that Claude opens when a job matches it. She expects to revise hers, because a skill is rarely right the first time.

**The test.** She could run the skill on one of her own documents, but she has nothing at hand to share. She opens a new chat, turns memory off for that chat only, and sends:

```text
Make up a realistic input for my protocol summary skill and show it to me. Then use the skill on it.
```

**Her judgment.** Suppose the summary that comes back buries the reagent list in a paragraph, and she wanted it at the top. She rewrites the summary herself until it has the form she had in mind.

**The feedback.** Staying in the chat where the test ran, she pastes her rewrite in place of the bracketed text:

```text
This is a better version of it:

[your improved version]

What would you change about the instructions in the skill in order to do this more reliably?
```

The prompt shows Claude a finished example of what better looks like. Its question targets the skill's instructions rather than this one summary, so that the skill does better the next time it runs.